The Box Agent, using Claude's pre-built skills, analyzes spreadsheets through their full structure rather than just text extracted by RAG (retrieval-augmented generation). Anthropic's Box case study also notes that PowerPoint generation depends on judgment that is hard to specify, let alone replicate. Darryl Sladden, Staff Product Manager for AI at Box, said, "PowerPoint files have a lot of taste." He added, "It's really the designer's mind that I always find is most valuable, that it's actually been trained in."